The Our World in Data plugin in the Claude marketplace needs no API key. Its listing closes the description with the words "No API key." The plugin's agent skills search published charts, explorers and articles, fetch the data and metadata behind them, embed charts and cite original sources, and the listing asks for no key to do so.